# Design note: isolating the proxy in a Claude Enterprise MCP tunnel

The reference Docker Compose deployment for a Claude Enterprise MCP tunnel has three services: `setup`, `mcp-proxy` and `tunnel-client`. The proxy sits in front of your MCP servers and does not authenticate its caller. Any process able to reach it can therefore reach those servers.

**Network and host.** Three practices keep other processes away from the proxy:

* Add no `ports` entries to the Compose file.
* Attach no other containers to the Docker network that Compose creates.
* Restrict who may run processes on the host.

**Container hardening.** Each of the three services merges in one shared block through `<<: *hardening`:

```yaml
x-hardening: &hardening
  user: "65532:65532"
  read_only: true
  security_opt:
    - no-new-privileges:true
  cap_drop:
    - ALL
  logging:
    options:
      max-size: "10m"
      max-file: "3"
```

The host's `data` directory is owned by that same numeric user and group, with mode `0700`. It comes from `sudo install -d -m 0700 -o 65532 -g 65532 data`.

**File access.** The proxy must not read the certificate authority (CA) key or the connect token, which is the credential that the tunnel client connects with. It therefore gets no mount of the whole `data` directory. Three individual files are bind-mounted read-only, each with `create_host_path: false`: `./config/mcp-proxy.yaml`, `./data/tls.crt` and `./data/tls.key`. Its command carries two flags, `-config=/etc/mcp-gateway/config.yaml` and `-tunnel-domain=${TUNNEL_DOMAIN:?}`.

**Ownership of the result.** Anthropic supplies this layout as a reference deployment. The engineer who deploys it is responsible for fitting it to the security requirements of their own organization.